**A lookup table of model names that keeps going stale**

Lars keeps a long table of exact model identifiers in his translation server so that it can suggest one to whichever app connects. He is tired of editing it.

His server uses Model Context Protocol (MCP) Sampling, in which a server asks the client for a model generation. The `hints` in its model preferences suggest specific models or whole families. Each hint is treated as a substring that matches model names flexibly, and multiple hints are evaluated in order of preference, so two entries can replace his table:

```json
{ "hints": [{ "name": "claude-3-sonnet" }, { "name": "claude" }] }
```

Hints are advisory only, and the client makes the final model selection. Lars should also plan his exit, since Sampling is deprecated as of protocol version `2026-07-28`. Existing implementations should migrate to LLM provider APIs, and new ones should not adopt it.